`user_location` is an optional block at `tools.agent_toolset_20260401.configs.web_search.user_location` in the `anthropic_beta_agent` resource of the Anthropic Terraform provider. It supplies an approximate user location so that web search results can be localized. Its four string fields are all optional: `city`, `country` (a two-letter ISO 3166-1 code in uppercase), `region` (a region or state name) and `timezone` (an IANA timezone identifier such as "America/Los_Angeles").

```terraform
# inside tools.agent_toolset_20260401.configs.web_search
user_location = {
  city     = "Los Angeles"
  country  = "US"
  region   = "California"
  timezone = "America/Los_Angeles"
}
```